**How does `Thinking = new ThinkingConfigAdaptive { ... }` even compile? The types on the two sides don't match.**

An implicit conversion bridges them. In the Anthropic C# SDK, the `Thinking` property of `MessageCreateParams` is declared as `ThinkingConfigParam?`, and that type converts implicitly from the concrete variant classes. You construct the variant you want and assign it, with no wrapper object around it:

```csharp
using Anthropic.Models.Messages;

var parameters = new MessageCreateParams
{
    Model = "claude-opus-5-6",
    MaxTokens = 16000,
    Thinking = new ThinkingConfigAdaptive { Display = Display.Summarized },
    Messages = [new UserMessageParam { Content = "Solve: 27 * 453" }],
};
```

Compiling is separate from being accepted, though. Claude Opus 5.6 takes `ThinkingConfigAdaptive`, but it returns a 400 for `ThinkingConfigDisabled` or a thinking budget.